**Q: Do Claude Code's large-repo settings conflict? I assumed I had to pick one approach.**

You don't have to pick. Each setting is independent, and they layer rather than replace each other, so use whichever ones fit your repository:

- Per-directory CLAUDE.md files load only the conventions for the code you touch.
- `claudeMdExcludes` skips CLAUDE.md files for packages you never work in.
- `Read` deny rules keep Claude out of build output, generated code and vendored dependencies.
- A code intelligence plugin finds symbols through the language server.
- `worktree.sparsePaths` limits what a worktree checks out.
- `--add-dir` or `additionalDirectories` opens a sibling package or another repository.
- Per-directory skills supply area-specific procedures.
- A plugin in an internal marketplace distributes one set of conventions.

Decide where you'll start Claude first, because that determines where your settings files live.